**How a session gets new work after its sandbox is dropped**

Losing a sandbox to token expiry does not stop a session from receiving further work in the Kubernetes recipe for Claude Managed Agents self-hosted sandboxes. Session tokens last only a limited time, and the server drops any sandbox that is still running a session at the moment its token lapses. From that point, the event that puts new work in the queue is the next message sent in the session.